`drawParticipant` is a Zoom Apps Layers API call that draws a participant's video at a given position and size. Its reach depends on the mode. In immersive mode, which controls the entire meeting view, it can draw any participant. In camera mode, which overlays content on the user's own camera feed, it is self only. The Zoom plugin's camera mode example therefore passes the user's own UUID, with `rtWidth` and `rtHeight` holding the virtual camera frame size:

```javascript
await zoomSdk.drawParticipant({
  participantUUID: myUUID,
  x: 0, y: 0,
  width: rtWidth, height: rtHeight,
  zIndex: 1,
  cameraModeMirroring: true
});
```